For weeks the `ant` command-line worker has handled tool calls for a translation bureau's document agent, with a fresh self-hosted sandbox started for every job. Now the bureau wants the agent to consult its in-house glossary, and the developer is hunting for a CLI option that plugs in the lookup function.

No such option exists. In Claude Managed Agents (beta), the glossary lookup is a custom tool, one that the bureau's own code executes, and the `ant` CLI worker has no way to register a custom tool implementation. The prebuilt worker that can serve custom tools is the SDK worker, `EnvironmentWorker`, which only the Python, TypeScript and Go SDKs have.

The bureau's one-sandbox-per-job design is the sandbox-per-session pattern. In that pattern the SDK worker runs inside the sandbox, with the glossary function registered on it.